The `org_join_request_*` activity types in the Compliance API describe requests to join an organization. `org_join_request_created` means a user asked to join, `org_join_request_approved` means an admin approved the request, and `org_join_request_instant_approved` means it was approved instantly. `org_join_request_dismissed` is an admin dismissing one request, and `org_join_requests_bulk_dismissed` is an admin dismissing requests in bulk. Proposals to join a parent organization use different types in `GET /v1/compliance/activities`: `org_parent_join_proposal_created` and `org_join_proposal_decided`, the latter holding an approve or reject decision.